Some cloud accounts linked to Anthropic for Claude usage offer no way to refresh them in the Verification Portal. Two conditions must both hold for the option to show: the account is an AWS account or a Google Cloud project, and it was linked through the standard "Link a cloud account" steps. An Azure subscription therefore doesn't have it. For an account that qualifies, go to **Linked accounts**, open the account, and use the **Refresh** button after checking for reasons to wait, because you can't undo the resulting link yourself.